`content_block_delta` events are absent when an on-demand compaction response is streamed. On-demand compaction is the Claude API beta (header `compact-2026-09-04`) that returns a signed summary called a `compaction` block. In the stream, one `content_block_start` event contains the block in full, and `content_block_stop` comes after it. A client should also tolerate `ping` events, which can show up ahead of the start event or between the start and the stop.